**Testing and enforcing an organization policy**

A Claude Approvals organization policy, once `.claude/approvals.yml` is merged in `claude-config`, is tested first and enforced afterward:

1. Pick a repository with no policy file, open a pull request that changes a file the rules match, and look for the **Claude Approvals** check.
2. In `claude-config`, delete the `mode: observe` line if the file has one.
3. Require the check in each repository that the rules match.